The owner of a small bicycle-repair chain asks his web developer whether their booking system can send a message through Zoom's contact center, and how many calls there are to learn for that.

Under the Messaging tag of the Zoom Contact Center API there is just one. The Zoom plugin's endpoint inventory in Anthropic's knowledge-work-plugins repository lists it as "Send a message", operation ID `SendaMessage`:

```
POST https://api.zoom.us/v2/contact_center/messages
```

The developer should not confuse it with `GET /contact_center/messaging/messages`, which belongs to the Logs tag and lists message history. Scopes are defined per operation, often with granular names, so she checks the Zoom API Hub page for this operation before implementing it.